**Q: Could someone show a complete example? I'd love a reviewer persona in Claude Code that I can use in all my projects.**

Create an output style, a markdown file of saved instructions for Claude's role, tone, and format. Saving it as `~/.claude/output-styles/code-reviewer.md` makes it available across projects. The frontmatter sits between the `---` lines, and the prompt text comes after:

```markdown
---
name: Code Reviewer
description: Thorough code review assistant
keep-coding-instructions: true
---

You are an expert code reviewer.

For every code submission:
1. Check for bugs and security issues
2. Evaluate performance
3. Suggest improvements
4. Rate code quality (1-10)
```

The `keep-coding-instructions: true` line retains Claude Code's software engineering instructions. It applies only to sessions on the full system prompt and has no effect on the shorter one.